**Worked example: one chat with the DoubleVerify plugin for Claude**

Suppose a user has added the DoubleVerify (DV) plugin from the Claude marketplace. The plugin is in Beta, and its listing presents it as the single plugin for all DV agentic capabilities, linking users to campaign performance data, insights, recommendations and workflows from DV. The steps below show what the descriptions of the plugin's skills call for in an illustrative conversation.

**Step 1: the user asks how a campaign is performing.** DV MCP (Model Context Protocol) tools are present in the session, so the dv-reporting skill is to be loaded first. Its instructions require loading it before any DV MCP tool is called, and they name it the required entry point for all DV Pinnacle data access on this surface.

**Step 2: a data tool needs a program.** The DV data tool that would answer the question requires a `program_id` argument. That condition is the cue for dv-program-context, the skill that settles which PIAM program applies to the current chat. It does so by calling `list-my-programs` and then confirming the program with the user.

**Step 3: the user reports a problem.** Later the user types "log a bug" and explains what went wrong with the plugin. This is an explicit request to leave feedback, which is the stated condition for dv-feedback. That skill records feedback volunteered by the user about the DV agent plugin into DoubleVerify's analytics logs. The phrase "send feedback to DV" would have met the same condition.

Steps 2 and 3 depend on circumstances: the first arises when a tool requires `program_id`, and the second when the user asks to give feedback.